**One big pile of repositories, or one scan each?**

Arjun, head of engineering at a travel startup, has a booking team that owns a backend and a client app, plus a separate data team. His first idea is to put everything together. His second is to scan every repository alone.

Claude Security, in beta for Claude Enterprise accounts on Claude.ai, organizes repositories into Projects, and the suggested layout lies between his two ideas.

Creating one Project per service or team keeps findings attributable, and reviewers don't have to wade through results belonging to someone else. Repositories that work together should share a Project, because Claude can then trace issues across them.

So Arjun creates one Project holding the booking backend and its client app, and another for the data team. Each can contain up to eight repositories from GitHub or other Git providers.